**What Claude works out before planning a science lesson**

`k12-lesson-plan-creation` is one of four agent skills included with Claude for Teachers and published in Anthropic's GitHub repository anthropics/k12-teacher-skills. It builds classroom-ready, standards-aligned lesson plans. When the requested subject is science, the skill loads `references/science.md`, a file titled "Science — lesson pedagogy".

That file begins by having Claude read the conversation before it asks the teacher anything. Four things are to be assessed: the teacher's state, whether the teacher uses the OpenSciEd curriculum, the grade band, and the standard and phenomenon context.

A state can surface in three ways. The teacher may name it, may say "I teach in [state]", or may use a state-specific code such as TEKS, SOL, OAS or CA-NGSS. Once found, the state becomes the jurisdiction in the standard lookup against the Learning Commons Knowledge Graph, a connector that gives Claude access to academic standards across all 50 states. The default standard framework changes to match.

For standard and phenomenon context, Claude notes whether the teacher gave a topic or a code, either a state code or an NGSS Performance Expectation such as `MS-LS2-3`, and whether an anchoring phenomenon or unit context was named. Where these are absent, Claude draws on the Knowledge Graph calls and marks its selections as suggested in Section 1 of the plan.

Questions come only when key information is still missing, and they follow a fixed priority: grade level first, then topic or standard, then unit position if it is helpful context, and last the state if it cannot be inferred. Everything else is inferred. Three defaults apply silently: NGSS, a lesson of 45–60 minutes, and universal access design.